Responders in a dedicated incident channel see the finished investigation at the channel's top level as well, whereas a team's standing monitoring channel keeps it inside the thread of the alert. The post in question is labeled `🏁 [Investigation complete]`. It carries the complete ranked report with its tables and, as a default, a key-signal chart, a mechanism diagram or both. It is the closing output of the `incident-investigate` skill in Anthropic's claude-tag-oncall plugin.